A backend developer is tired of a tool that only finishes the line she is typing and wonders whether other teams found something that handles a whole task. Engineers at World Wide Technology (WWT) had the same complaint, as told in Anthropic's case study. Marc DeSantis, Senior Director responsible for WWT's AI Center of Excellence, said the coding tools WWT's engineers had tried before were falling short. Claude, he said, could work as an agent, carrying a coding task through many steps instead of suggesting code one line at a time. That difference quickly made it one of the engineers' preferred tools. Speaking of WWT's adoption, which began in February 2026 around Claude Opus 4.5, he said: "We can actually start to use agent coding, and not just line-by-line autocomplete."